# Late arrivals and the two reading windows

An activity in the Claude Compliance API Activity Feed carries a `created_at` timestamp, and it also has a moment at which a query can first return it. The gap between the two is the indexing lag, which is usually 1 minute. Security posture activities (type `org_security_control_attestation_updated`) can exceed that lag: any of them may become queryable later, with a `created_at` that already lies in the past.

Consider a collector that feeds a security information and event management (SIEM) system and remembers only how far it has read. Whether it keeps a cursor or advances `created_at.gte`, it has already passed the timestamp of a late activity, so it never sees that activity. Two overlapping reads close the gap.

**The short window.** Every run reads the last 4 hours again and drops whatever is already stored. The schedule follows the needs of your alerts, and every 5 minutes is one example.

**The long window.** Once a day, the same loop runs with 15 days in place of 4 hours. This pass also reads an activity that becomes queryable up to 14 days after its `created_at`. Whenever a daily pass completes, the collector records the time at which it started.

Overlap means that consecutive runs return the same activities, so deduplication on `id` is mandatory. The set of stored IDs can be trimmed under one condition: an `id` may be deleted only if it was stored more than 16 days before the latest recorded start of a completed daily pass. The age is measured against that recorded start and not against the current time, so the cutoff stays where it is while daily passes are failing.